Finding problematic material in a Claude conversation that someone has shared leaves a person with two routes for asking that it be blocked or removed. Anything inside the shared conversation can be flagged by either one. The route outside the product is Anthropic's standalone reporting form, and the route inside the product is the button labeled "report" on the shared content itself.